**Questions and answers: memory stores on self-hosted Managed Agents workers**

These answers apply to Claude Managed Agents (beta) sessions that run on your own workers with memory stores attached. The worker keeps a local directory for each store and syncs it with the store.

**My agent deleted a memory, I shut the worker down cleanly, and the memory is still there. Why?**
Teardown after a cancellation uploads files that are new or changed and clears the local store directories, but it transmits no deletions. The deleted memory disappears from the store only if a sync before the shutdown already deleted it.

**Does shutting down with SIGTERM lose the agent's latest edits?**
A canceled worker still uploads them, provided it gets the time. With the `ant` CLI worker, the signal handling is built in. A worker that is hard-killed before teardown loses whatever had not synced.

**Will the session tell me when a sync fails?**
No. The worker records a sync failure in its own log and passes nothing to the session, so the log is the place to look.

**Does the agent learn about any memory failure?**
It learns about a refused write. When a read-only store rejects a write, the agent receives a tool error.

**My session went `idle` right after a worker claimed it. What now?**
With a `requires_action` stop reason and no error event, check the worker log for a mount failure. Repair the cause on the host and send a `user.interrupt` event, which requeues the work so that the next worker to claim it tries mounting again.